Someone who wants to use Claude Code in VS Code but can't find the Claude icon still has other routes in. The Status Bar is one, and the Command Palette is the other. Either of them opens the Claude Code extension's chat panel, so they are an alternative to checks such as opening a file or reviewing workspace trust.